Hunting through the request builder for a switch that produces live output, the developer of a Java gym-membership kiosk finds nothing to change in the working setup. Nothing needs to change there. The Claude Java SDK builds its beta tool runner, the helper that runs tools for Claude and manages the conversation, identically in both modes:

```java
BetaToolRunner runner = client.beta()
    .messages()
    .toolRunner(MessageCreateParams.builder()
        .model(Model.CLAUDE_OPUS_5_6)
        .maxTokens(1024)
        .addUserMessage("Add a 15 locker fee to a 27 day pass.")
        .addTool(calculateSum)
        .build());
```

`calculateSum` is the kiosk's addition tool. What you iterate decides what you get. `for (BetaMessage message : runner)` delivers `BetaMessage` objects. Looping over `runner.streaming()` delivers a `StreamResponse<BetaRawMessageStreamEvent>` for each turn instead. The streaming form adds one duty: close each `StreamResponse` after use, for example with `try (stream) { ... }`.